**Who pays for Claude Tag usage, channel vs. DM?**

It depends on where the conversation happens. Work that Claude Tag does in a Slack channel bills to the organization. A one-to-one direct message runs on your own claude.ai account when you have connected one, and its usage bills to your seat, not to the organization's service key. For example, asking Claude in a team channel to chart last week's signups is organization usage, while making that request in your one-to-one DM counts against your seat. Group DMs that include Claude bill to the organization, like channels.